**Should every "Look into" result page someone immediately?**

*My daily job comparing stored Compliance API attestation activities with the Security posture endpoint alerts on each Look into verdict, and it's noisy.*

Most of them should wait. Act on a Look into only if the next run that reads the organization shows it again. When a run fails to read the organization, it neither counts as that confirmation nor restarts the wait.

Three decision-table rows differ. Row 6, where the Security posture page may be showing a failing check as Passed, gets acted on at once. Rows 10 and 11, where your store lacks an activity, follow the placeholder rules instead; a placeholder is a record standing in for what one side lacks.